**Four contract-side templates compared: the claim-chart skill in claude-for-legal**

Under its Contract heading, `element-templates.md` (a reference file for the claim-chart skill in Anthropic's Litigation Counsel plugin) lists baseline elements for four claims. Each list is a starting point that the user's jurisdiction can override.

| Claim | Baseline authority | Elements |
|---|---|---|
| Breach of contract | Restatement (Second) of Contracts; CACI 303 | Contract exists; plaintiff performed or was excused; defendant breached; causation; damages |
| Implied covenant of good faith and fair dealing | Restatement (Second) of Contracts § 205; CACI 325 | Contract exists; plaintiff did all or substantially all it required; all conditions for defendant's performance occurred; defendant unfairly interfered with plaintiff's right to its benefits; plaintiff was harmed |
| Promissory estoppel | Restatement (Second) of Contracts § 90 | Clear and unambiguous promise; reasonable and foreseeable reliance; actual detrimental reliance; injustice avoidable only by enforcement |
| Unjust enrichment / quantum meruit | Restatement (Third) of Restitution and Unjust Enrichment | Plaintiff conferred a benefit on defendant; defendant knew of it (some jurisdictions); defendant accepted and retained it where keeping it unpaid is inequitable |

CACI is California's pattern jury instruction set.

Three templates carry caveats. For breach of contract, some jurisdictions require offer, acceptance, consideration, and mutual assent to be pleaded separately, and the statute of frauds may add a writing requirement for certain contract types, as a defense rather than a prima facie element. Most states recognize the implied covenant claim; New York does not treat it as an independent tort (limited to the insurance context), while California requires a contract and treats it as a separate cause of action. Unjust enrichment varies significantly: some jurisdictions require that no adequate legal remedy exist, and some refuse a standalone claim where a valid contract governs the same subject matter.